**Right now I page through the whole list of increase requests to see whether a single one was resolved. Surely there's a direct fetch?**

There is. The Claude Enterprise Spend Limits API offers `GET /v1/organizations/spend_limit_increase_requests/{id}`, which returns one spend limit increase request (a member's ask for a higher limit) by its ID. The Python SDK method is `retrieve`:

```python
import anthropic

client = anthropic.Anthropic()

increase_request = client.beta.organization.spend_limits.increase_requests.retrieve(
    "slir_01AbCdEfGhIjKlMnOpQrSt"
)
print(increase_request.id, increase_request.status)
```

The `status` you get back is `pending`, `approved`, or `denied`, and the last two are terminal. Authenticate with an Enterprise Admin API key that has the `read:spend_limits` scope. Claude Platform (Claude Console) organizations can't use this API.